**Where the identity token comes from in Workload Identity Federation**

A program that calls the Claude API has to prove who it is. Under Workload Identity Federation, abbreviated WIF, the proof is an identity token with a short lifetime, and the party that issues it is an identity provider that the developer's organization already uses. WIF setups are described with three concepts: service accounts, federation issuers and federation rules.

SPIFFE, the CNCF standard for issuing identity to workloads, gives a concrete picture of how these concepts work together. Each workload has a stable URI of the form `spiffe://<trust-domain>/<path>`, and SPIRE, the open-source reference implementation, issues that identity on demand as a signed token called a JWT-SVID. The operator registers the URL of the SPIRE OIDC Discovery Provider as a federation issuer and writes a federation rule that matches the SPIFFE ID. The workload then presents its JWT-SVID to Anthropic's token-exchange endpoint, and a successful exchange returns an `access_token` that starts with `sk-ant-oat01-`.

SPIFFE is one provider option among several. An organization that manages machine identities as service applications in Okta can federate those identities to the Claude API through WIF. Teams that run their own Kubernetes clusters have a further option, because workloads in a self-managed cluster can authenticate with projected service account tokens, which are native to the cluster. That Kubernetes option suits clusters that do not run SPIRE.